Models that are given general capabilities and left to find their own approaches consistently do better than models into which human-specific reasoning has been encoded, according to an observation from AI research that Anthropic cites in its article on the CLUE security platform. What this implies for detecting and responding to threats has been on the minds of Jackie Bow and the Anthropic Detection Platform Engineering team, where she is technical lead. AI researchers call the observation "the bitter lesson".